Hana, a freelance translator, noticed that her writing app was sending prompts to the model on behalf of a glossary plug-in without showing her anything first. She asked the app's developer whether she could see and stop those requests.

The plug-in is a Model Context Protocol (MCP) server, the app is the client, and the requests use MCP Sampling, where a server asks the client's LLM for a completion. The 2026-07-28 specification's security considerations state that clients SHOULD implement user approval controls. A human SHOULD always be in the loop and able to deny a request. Applications SHOULD make requests easy to review, let users view and edit prompts before sending, and show generated responses before delivery.

Since Sampling is deprecated as of `2026-07-28`, new implementations SHOULD NOT adopt it, and existing ones SHOULD move to direct LLM provider APIs.